**Q: I'm estimating request volume for a LlamaIndex multi-document agent on Claude. One `query()` equals one API request?**

No, a single call triggers several. In the Claude Cookbook "Multi-document agents" notebook (Python, published March 2, 2024, configured with Claude Opus 5.5), each sample `query_engine.query()` call logged four POST requests to the Claude API, even though the selected city's `ReActAgent` made just one tool call. Every request appeared as this line:

```
HTTP Request: POST https://api.anthropic.com/v1/messages "HTTP/1.1 200 OK"
```

In the trace, one such line came before the agent's first Thought, one before the Observation (the tool result), one before the final Thought, and one after the Answer. The count was four for the `vector_tool` lookups about Toronto and Houston and also for the `summary_tool` requests about Boston and Chicago.